A researcher runs a Rust assistant on a field laptop with a shaky connection. She wants each call to Claude to give up after a set time, and she wants the program's main object to be creatable before any tool server is running.

The constructor in the Rust Model Context Protocol (MCP) client tutorial does both. `MCPClient::new` builds a `reqwest` HTTP client with a timeout and leaves everything else empty:

```rust
const REQUEST_TIMEOUT: Duration = Duration::from_secs(120);

fn new() -> Result<Self> {
    Ok(MCPClient {
        http: reqwest::Client::builder()
            .timeout(REQUEST_TIMEOUT)
            .build()
            .context("Failed to build HTTP client")?,
        session: None,
        tools: Vec::new(),
        output_schemas: HashMap::new(),
    })
}
```

`REQUEST_TIMEOUT` is 120 seconds and applies to each request sent to Anthropic's Messages API. The new client has no MCP session, no tools and no output schemas. The `connect_to_server` method fills those in later.